The Claude Security plugin for Claude Code is installed from the official Anthropic marketplace, `claude-plugins-official`. Two commands do it, both in the same session: one installs the plugin and the other reloads plugins.

```
/plugin install claude-security@claude-plugins-official
/reload-plugins
```

If Claude Code reports that the marketplace is not found, the user adds it first and then retries the installation:

```
/plugin marketplace add anthropics/claude-plugins-official
```